**Q: First time setting up webhooks on Claude Platform on AWS. Which IAM permissions exist for them? I also need to regenerate the signing secret now and then.**

Webhooks have six actions under the `aws-external-anthropic` prefix, and each authorizes a single route:

| Action | Route |
| --- | --- |
| `CreateWebhook` | `POST /v1/webhooks` |
| `GetWebhook` | `GET /v1/webhooks/{id}` |
| `ListWebhooks` | `GET /v1/webhooks` |
| `UpdateWebhook` | `POST /v1/webhooks/{id}` |
| `DeleteWebhook` | `DELETE /v1/webhooks/{id}` |
| `RotateWebhookSecret` | `POST /v1/webhooks/{id}/regenerate_signing_secret` |

Regenerating the signing secret has its own action, `RotateWebhookSecret`. `UpdateWebhook` covers only `POST /v1/webhooks/{id}`, so the role that regenerates secrets needs `aws-external-anthropic:RotateWebhookSecret` in addition to whichever of the other five it uses.